# How to call the Messages API on Claude Platform on AWS with curl

The beta Create a Message endpoint of the Messages API takes a list of input messages and returns the next message in the conversation. These steps build a non-streaming request to `claude-opus-5-5` on Claude Platform on AWS, following Anthropic's sample request for that platform.

1. **Build the URL.** The AWS region is part of the hostname: `https://aws-external-anthropic.$AWS_REGION.api.aws/v1/messages`.
2. **Sign the request.** Authentication uses SigV4, the AWS request-signing scheme. Pass `--aws-sigv4` with the region and the service name `aws-external-anthropic`, pass the access key ID and secret access key through `--user`, and send the session token in the `x-amz-security-token` header.
3. **Add the remaining headers.** The sample sends three more: `Content-Type: application/json`, `anthropic-version: 2026-10-21` and `anthropic-workspace-id`, which carries the value of `$ANTHROPIC_AWS_WORKSPACE_ID`.
4. **Set a timeout.** With `"stream": false`, the sample sets curl's timeout option to `--max-time 600`.

```bash
curl https://aws-external-anthropic.$AWS_REGION.api.aws/v1/messages \
    -H 'Content-Type: application/json' \
    -H 'anthropic-version: 2026-10-21' \
    --aws-sigv4 "aws:amz:$AWS_REGION:aws-external-anthropic" \
    --user "$AWS_ACCESS_KEY_ID:$AWS_SECRET_ACCESS_KEY" \
    -H "x-amz-security-token: $AWS_SESSION_TOKEN" \
    -H "anthropic-workspace-id: $ANTHROPIC_AWS_WORKSPACE_ID" \
    --max-time 600 \
    -d '{
          "max_tokens": 1024,
          "messages": [{"content": "Hello, world", "role": "user"}],
          "model": "claude-opus-5-5",
          "stream": false
        }'
```

Five environment variables must be set before the command runs: `AWS_REGION`, `AWS_ACCESS_KEY_ID`, `AWS_SECRET_ACCESS_KEY`, `AWS_SESSION_TOKEN` and `ANTHROPIC_AWS_WORKSPACE_ID`. The region is used twice, once in the hostname and once in the signing string.